**We left the OAuth scope at its default, so Claude's GitHub access is read-only, right?**

No. When the entry for Claude Desktop's local GitHub connector (third-party inference) has a client ID, the default scopes are `repo read:org read:user`, and `repo` grants both read and write access to the repositories that the user can reach. A broad scope alone won't keep sessions read-only. Pair it with `readOnly`, which removes the write tools from the server, or with a restrictive `toolPolicy`, the field that locks approvals per tool. To limit what the token itself can do, request a narrower `scope` list, or use a GitHub App with minimal permissions. For a GitHub App, the permissions come from its registration and the entry's `scope` field is ignored.